An HR operations lead at a consulting firm watches requests for side work stall for the same reason each time. The first description is too thin, and a reviewer has to write back again and again for details.

Anthropic describes the same problem in its own conflict-of-interest review, where reviewers used to follow up with employees over multiple rounds to surface details. Its legal team addressed this with the Outside Business Activity Request Form, used by Anthropic employees who want to consult or join a nonprofit board.

In that workflow Claude reads the form, asks for more information if needed, and proposes an outcome. The recommendation lands in the legal team's queue with the analysis already completed. A lawyer then considers it for approval, with the detail-gathering already handled by Claude.